`git.commit_author_email` (`CMA_GIT__COMMIT_AUTHOR_EMAIL`) supplies the author email address on an agent's commits in self-hosted Claude Managed Agents, and its default is `noreply@anthropic.com`. It has a partner, `git.commit_author_name` (`CMA_GIT__COMMIT_AUTHOR_NAME`), which supplies the author name and defaults to `Claude`. An operator who changes one of the two settings sets the other along with it.